A settings screen that lets end customers edit the system prompt, pick which tools Claude uses, or enter their own "custom instructions" hands them control over what Claude is told. Making those settings optional doesn't change the guidance. A product that aims to stay non-promptable leaves all three out and keeps authorship of instructions with the developer, which is the guardrail called "Write every instruction yourself."